**Runbook: the agent saved, but the session will not start**

*Applies to:* Claude Managed Agents (beta header `managed-agents-2026-04-01`), when an agent with `web_search` or `web_fetch` settings was accepted and a later session create or session update is rejected.

**Step 1. Look at the environment's networking.** A cloud environment with `limited` networking has an `allowed_hosts` list, and session create and update check the web tools' `allowed_domains` against it. An enabled tool's entry that is not within `allowed_hosts` causes a 400 error. Add the host to `allowed_hosts`, or remove the entry.

**Step 2. Mind the two matching rules.** An `allowed_hosts` entry matches one exact host unless it starts with `*.`. A tool entry, by contrast, covers its own host plus every subdomain, and case is ignored. So the tool entry `example.com` includes `docs.example.com`, while `docs.example.com` includes neither `example.com` nor `api.example.com`.

**Step 3. Check what an edit gives up.** Replacing `example.com` with `www.example.com` in a tool's list drops the bare site, because `www.` is an ordinary subdomain. Only the bare domain covers both names. Listing the pair is legal, as they count as different domains.

**Step 4. See whether the request supplies `tools`.** Web tool settings are validated on agent create and update, and again on any session create or update that supplies `tools`. Such a request can be rejected for reasons tied to the search and fetch providers:

- `allowed_domains` names a domain that Anthropic's crawler is not allowed to access.
- `user_location.country` is unsupported by the search provider.
- `user_location.timezone` is not a valid IANA name such as `America/Los_Angeles`.

The `user_location` object sits on the `web_search` entry, localizes results, and shares its fields with the Messages API parameter of the same name.